`Anthropic.Aws` is the Anthropic C# SDK's NuGet package for Claude Platform on AWS, and it should not be confused with `Anthropic.Bedrock`, which serves Amazon Bedrock. The client to use from `Anthropic.Aws` is `AnthropicAwsClient`, available in beta. Its workspace is specified in one of two places: the `WorkspaceId` setting on the client, or the `ANTHROPIC_AWS_WORKSPACE_ID` environment variable.